**Is the editor tool excluded from HIPAA readiness?**

*I had the impression that Claude tools which touch files fall outside HIPAA readiness. Is the text editor tool one of those?*

That impression doesn't hold for this tool. The HIPAA status of Claude's text editor tool, the Anthropic-defined tool for viewing, creating and editing text files, is Eligible. The applicable endpoint is `/v1/messages`, the Messages API, with the `text_editor` tool.

Zero data retention is listed as a separate item with its own status. There the tool is also eligible, but restrictions apply to Covered Models. The tool itself is client-side and runs in your environment.